# Discovery route and readiness route compared

The Claude Tag gateway sample (anthropics/claude-tag-wif-gateway-sample) serves two routes that describe the caller's standing instead of proxying a request. Both require a Claude Tag identity token, which the gateway validates and maps to a principal, an identity defined in the gateway's config.

| | Discovery route | Readiness route |
|---|---|---|
| Address | `GET /list-services` | `GET /` or `POST /` |
| Purpose | Lets the model learn at runtime what the gateway wraps | Confirms that a token is valid and maps to a principal |
| Success response | The services the calling agent's principal may use | `{"ok": true}` |
| How it is reached | Named, with the gateway, in the custom instructions of the scope whose bundle holds the gateway | Probed by the console's connection check |

The README presents the discovery route as one useful pattern and says an OpenAPI spec is an equally valid shape.

The readiness route runs the same validation and mapping as every other route. It ignores the request body, forwards nothing, and discloses nothing that a caller could not already learn from `GET /list-services`. It is not an unauthenticated health check, so a probe sent without a token receives 401.

Its failure responses can be read alongside the gateway's authorization log:

- **403** means the token was valid but had no mapping.
- **401** covers any other token failure. A missing, malformed or failed-verification token is logged as `invalid_token`, with no subject, because claims in an unverified token cannot be trusted.
- **503** means the issuer's key set could not be fetched, which the log records as `verification_unavailable`.